The Model Context Protocol (MCP) design principle "capability over compensation" poses a specific question when a proposal exists primarily because current models struggle without it: will models outgrow the need before MCP can shed the added weight? The question reflects the principle's premise that models improve faster than protocols evolve, so complexity can outlast the limitation that motivated it.